Noor is building a study-help chat window that streams answers from Claude Fable 5. She worries about a safety classifier, one of the automated checks that run on every Fable 5 request, blocking a reply halfway through, and she has started writing code to erase the half-finished text.

She can delete that code. With server-side fallback (a beta on the native Claude API and Claude Platform on AWS), nothing already streamed is discarded. The final message holds the partial output, then a `{"type": "fallback"}` content block marking the switch, then the fallback model's continuation. In the Python SDK:

```python
from anthropic import Anthropic

client = Anthropic()

with client.beta.messages.stream(
    model="claude-fable-5",
    max_tokens=1024,
    messages=[{"role": "user", "content": "Hello, world"}],
    betas=["server-side-fallback-2026-06-01"],
    fallbacks=[{"model": "claude-opus-4-8"}],
) as stream:
    final = stream.get_final_message()

if final.stop_reason == "refusal":
    print("the whole chain refused")
else:
    print("".join(b.text for b in final.content if b.type == "text"))
```

The case she still has to handle is a final `stop_reason` of `"refusal"`, which means that every model in the fallback chain refused.